**Logging in doesn't end a usage-limit pause in the Claude Code terminal**

Typing a prompt, or going back to the earlier login, became the two events that end one kind of pause in Claude Code's terminal after November 17, 2026. A new login by itself left the pause in place, a change made in version 2.1.327. The pause concerned is that of a workflow stopped at a usage limit.